**`GET /v1/organizations/me` in the Claude API**

`GET /v1/organizations/me` is the Claude API endpoint titled Get Current Organization, one of the Organization endpoints. It retrieves information about an organization, and the organization it describes is the one associated with the API key that authenticated the request. The path ends in the fixed word `me` rather than an organization ID.

```
GET /v1/organizations/me
```